# Design note: previewing changes before `ant apply` writes them

Our Claude API resources are defined as repository files and synced with `ant apply`, an `ant` CLI command available from version 1.30.0. This note sets out how we look at a change before it reaches the workspace.

**Scope.** We run `ant apply .` from the repository root, which applies the whole project directory. Afterward, `claude-lock.json`, the lockfile that maps files to resource IDs, contains an entry for every project file.

**Preview only.** Adding `--dry-run` makes `ant apply` print the detailed plan and exit with nothing changed. We use it when we want to read a change and have no intention of applying it yet.

**Preview, then apply.** In an interactive terminal the command shows its plan and stops for approval:

```text
Apply these changes? (y)es / (n)o / (d)etails
```

The plan shows the credentials, host, organization, and workspace, along with the action for each file. We check the workspace before answering. The `d` answer expands the plan: a new resource shows its fields, and an update shows a field-by-field diff. This is the same detailed plan that `--dry-run` prints.

**What the tool can detect.** The lockfile supports two checks.

- When someone edits a file, the `hash` field reveals it, because `hash` fingerprints the content that `ant apply` last sent.
- When someone changes a resource outside the files, the check depends on the kind. An agent or skill has its recorded version compared with its current one. Environments, memory stores, deployments, and vaults are checked against the `updated_at` timestamp recorded in `stamp`.

Both checks read values from the lockfile, so we commit it along with the resource files.